The error `Unknown command: /usage-credits` can come from an outdated Claude Code install. Versions before v2.1.248 respond this way for members of an Enterprise trial, a self-serve Enterprise organization, or an Enterprise organization whose billing goes through AWS Marketplace. In those organizations, Claude Code v2.1.248 or later is needed before usage credits can be managed with `/usage-credits`.